**Can Claude help me design a new trial protocol using what earlier studies did?**

*I'm on a clinical operations team drafting a new protocol. I assumed the ClinicalTrials.gov connector in Claude was only for finding recruiting studies. Is it any use for design work?*

It is useful for more than recruitment. The ClinicalTrials.gov connector, which gives Claude access to the NIH/NLM registry of 500,000+ clinical studies, supports a use case called Systematic Protocol Design & Endpoint Benchmarking. In that workflow you design a new trial protocol based on industry standards and on precedent studies in the registry. In practice, you ask Claude which endpoints similar trials chose, what timeframes they measured them over, what eligibility criteria they set, and which investigators run trials in the field. Individual Claude users connect it under Settings > Connectors.